Pricing for Claude Opus 5.6, set against earlier Opus models, falls into three groups. It has the same prices as Claude Opus 5.5. It costs less per token than Claude Opus 5, Claude Opus 4.8 and Claude Opus 4.7. It also costs less per token than Claude Opus 4.6, Claude Opus 4.5 and Claude Opus 4.1, with a caveat for those three: the same text can take more tokens on Claude Opus 5.6.